App-behavior keys are Claude Desktop settings, such as update policy, restart window and network proxy keys, that a managed source can set without taking over the whole configuration. When an MDM profile or registry policy sets only these keys, the in-app configuration window stays editable. Values from the local configuration, a bootstrap server or the Enterprise Admin Console still apply, except for the keys that Claude Desktop takes from the profile alone. Such a profile still changes some behaviors on the device.